When an application calls several Claude models, such as Claude Fable 5.1, Claude Opus 5.6 and Claude Haiku 5.5, its maintainers may want to check where each one stands in its lifecycle and what has been committed about its retirement. For Claude Fable 5.1, the commitment is retirement no sooner than September 1, 2027. Status and retirement commitments for all Claude models are collected on one Claude Platform page, "Model deprecations", at https://platform.claude.com/docs/en/about-claude/model-deprecations.